**If I read through the `.mcp.json` in our repo, have I seen every MCP server Claude Code might load?**

No. In Claude Code, `.mcp.json` defines only the project-scoped Model Context Protocol (MCP) servers. You can check that file into source control, which makes it easy to review alongside your code, but it is one of several places servers come from.

Servers set up at other scopes are configured outside the repository, and so are claude.ai connectors. Plugins can add MCP servers as well. A teammate's session could therefore load servers that appear nowhere in the committed `.mcp.json`. Treat a review of that file as a review of the project-scoped servers only. An organization that needs to restrict which servers run uses managed MCP configuration.